# Decision guide: can my deployment use task budgets?

A task budget is an advisory token allowance that Claude paces against across an agentic loop. It is a beta feature limited to select models. Three questions settle whether it is open to you.

**Which API runs your agent?** Only the Messages API offers task budgets. If your agent runs on Claude Managed Agents, the feature is unavailable, and session budgets are what you use to cap spend there.

**Which platform hosts your calls?** You can use the beta on the Claude API, on Claude Platform on AWS, on Claude Models on Google Cloud (Anthropic managed or Google managed), and on Microsoft Foundry (hosted on Anthropic or hosted on Azure). Model coverage varies among them.

**Does the code need to run on several platforms?** Six models support task budgets everywhere the feature is offered:

- Claude Opus 5.5
- Claude Opus 5
- Claude Opus 4.8
- Claude Sonnet 5.6
- Claude Sonnet 5.5
- Claude Haiku 5.5

Choosing one of these lets you rely on task budget support whichever of those platforms you deploy to. Other models need a per-platform check. Claude Platform on AWS, for example, adds Claude Fable 5.2, Claude Fable 5.1, Claude Fable 5, Claude Opus 5.6 and Claude Opus 4.7 to those six, for eleven models in total, but lists no Claude Mythos model for task budgets.